Server first, records second, files third: a restored self-hosted Claude Managed Agents deployment goes through that sequence while its sandboxes stay off. Running the old server without sandboxes gives you time to fix what the backup rewound, including agents, environments, vault credentials, sessions and worker keys. Once those match your later changes, save each needed `/workspace` directory to a `.tar` file. Only then do you reach "Start the sandboxes", the step that erases the workspace files of sessions newer than the backup for good, whether or not idle cleanup is off.